**With async tools in my Managed Agents session, what happens to tool calls still in flight when I interrupt?**

The answer follows from how those calls are made. In a Claude Managed Agents (beta) session with async tools, the agent writes scripts and invokes its tools from within them. A `user.interrupt` event does more there than stop the agent's turn: on each thread that the interrupt reaches, it also ends the scripts that haven't finished and closes the calls belonging to them.

Keep this in mind for custom tools awaiting human approval. A call can close while someone is still reviewing it, and a simple handler would run the tool regardless.